**Q: My teammate filled in the agent proxy link I sent him, and I assumed the credential would go live right away. Nothing is using it, though. Also, why do I see two events in the Compliance API?**

Submission alone doesn't activate it. When a teammate submits a credential through an agent proxy provisioning link (the one-time link an organization owner generates), two things are created: the credential and a disabled rule. The credential takes traffic only after an organization owner enables it.

Two activities are expected in `GET /v1/compliance/activities`. `ccr_agent_proxy_provisioning_link_submitted` records the link-mediated lifecycle, meaning that the credential arrived through the link. The credential itself additionally emits `ccr_agent_proxy_credential_created`. Once an owner enables the credential, the feed records `ccr_agent_proxy_provisioning_link_enabled`.